**Q: If lead-finder derives the profile from data, what's the point of showing it back to the owner?**

The owner can know things that the customer data does not show. The Ideal Customer Profile guide of the lead-finder skill, in Anthropic's Small Business plugin, illustrates this with an HVAC contractor. The derived profile names commercial property managers with 3 or more buildings among the best customers, and the owner replies: "Right, but property managers with more than about 15 buildings go to the big regional firms. Cap it." The result is a cap on customer size. According to the guide, that correction is worth more than the entire enrichment step, and it only surfaces when the profile is shown back to the owner.